`client_tool_results` is a key inside the `url_sources` parameter of the web fetch tool in the Claude Messages API. Client-side tool results, the outputs that your application returns from its own tools, normally count as a place where fetchable URLs can come from. Giving the key the value `{"type": "none"}` removes them as a source, so Claude does not fetch a URL that appears only there.

```json
{
  "type": "web_fetch_20250910",
  "name": "web_fetch",
  "url_sources": {
    "client_tool_results": { "type": "none" }
  }
}
```